**Q: I saw a plugin called Finance in the Claude marketplace with a "Verified" label. Does that label mean Anthropic checked who the developer is?**

Yes. The Finance plugin carries the Verified developer tier, and Verified plugins come from developers whose identity Anthropic has verified. The plugin is listed at claude.com/marketplace/plugins/finance under the Finance category. Its listing says it streamlines finance and accounting workflows, from journal entries and reconciliation to financial statements and variance analysis. The stated aim is to speed up audit prep, month-end close and keeping the books clean. The listing also says that qualified financial professionals should review all outputs before they are used in reporting or filings.